**Q: I've done plenty of short-form ads and always ship them with captions on screen. What's the recommended way to get those when Claude is generating through QuickDesign?**

Add them after the video is generated, with a dedicated command:

```
quickdesign video subtitle
```

The `quickdesign` skill tells Claude never to let the video model (by default `seedance-2.0-r2v`) burn its own captions via the prompt, because, in the skill's words, "they hallucinate." The subtitle endpoint instead runs real ASR (automatic speech recognition) from ElevenLabs and, according to the skill, renders accurate karaoke-style captions. The generation prompt itself carries the line `No subtitles or on-screen text.` to suppress the model's burned subtitles, and the burned-in captions come from the separate subtitle step.